A web developer wants a separate cost for each client ticket. On an older Claude Code version, she wrote down the running total before and after every ticket and subtracted, because the number never went back to zero while the program stayed open.

From Claude Code v2.1.211 on, the subtraction is unnecessary. The session totals in `/usage` reset when `/clear` starts a new session, so the next session's total cost starts at $0. Before v2.1.211, the totals kept accumulating across `/clear` for the lifetime of the Claude Code process, which explains her old habit.

At the end of a ticket she runs two commands in this order:

```text
/usage
/clear
```

The order matters: she records the **Session** figures first, since `/clear` resets them. The `Estimated cost` she notes is an estimate intended for API users, not authoritative billing.